Code that must work across every current recommended Claude model has to respect the lowest limits in the set: 200K tokens of context and 64K tokens of output per response. The other 17 models allow 1M and 128K. The model that sets this floor is Claude Haiku 4.5, which remains Active on the Claude API. It is listed under the full ID `claude-haiku-4-5-20251001` and under the alias `claude-haiku-4-5`, the shorter ID that developers are told to use.